Beta `mid-conversation-tool-changes-2026-07-01` lets a Claude API application surface a late tool while keeping preserved thinking intact on models such as Claude Fable 5.2. It suits a large catalogue the model will mostly never use, and tools that connect later: an MCP server, a plugin, a permission granted mid-session. Leave the tool out of `tools` until it is available. On that turn, append it with `defer_loading: true` and announce it with a `tool_addition` block inside an appended `role: "system"` message. Never append a regular, non-deferred tool mid-conversation.